**Getting started with the Claude API in PHP**

Anthropic publishes an official SDK for PHP, and Composer installs it. One command brings in the SDK together with Guzzle:

```bash
composer require "anthropic-ai/sdk" "guzzlehttp/guzzle"
```

Next comes the client. The class is `Anthropic\Client`, and it can be constructed with no arguments because it finds credentials on its own. It reads `ANTHROPIC_API_KEY` from the environment, or uses another configured credential such as an `ant auth login` profile.

With a client in hand, a message request is a call to `$client->messages->create()`. The arguments are PHP named arguments written in camelCase, so the output limit is spelled `maxTokens`. The conversation goes in `messages` as an array of associative arrays, each with a `role` and a `content`.

```php
use Anthropic\Client;

$client = new Client();

$message = $client->messages->create(
    model: 'claude-opus-5-6',
    maxTokens: 16000,
    messages: [
        ['role' => 'user', 'content' => 'What is the capital of France?'],
    ],
);

foreach ($message->content as $block) {
    if ($block->type === 'text') {
        echo $block->text;
    }
}
```

The final loop prints the reply from Claude Opus 5.6. The response holds an array of content blocks in `$message->content`, and the check on `$block->type` ensures that `->text` is read only from text blocks. This version prints every text block. To print only the first one, place `break;` directly after the `echo` line.